A developer at a game studio is writing an internal design note for an agent that drafts quest text and polishes it until it satisfies a style checklist. One line of the note is still blank: can this run without data being retained?

The iterate-until-done behavior comes from outcomes in Claude Managed Agents, a beta feature used with the `managed-agents-2026-04-01` header. The developer supplies a description and a rubric, and a grader judges each draft.

For the blank line, the relevant term is zero data retention (ZDR). Outcomes are not eligible for it, with one exception: self-hosted Managed Agents under Legacy ZDR. Unless the studio's setup matches that exception, the note should say that ZDR does not apply. It can add that sessions are stateful resources whose transcripts remain until the studio deletes them.